**We were going to stand up browser automation so Claude can find articles on a topic and summarize them. A colleague says that's overkill. Is it?**

For that job, your colleague has a point. Claude Platform has two lighter options than the browser use tool for finding sources on the web and for reading pages you can point Claude to: the web search tool and the web fetch tool. Both are server tools, meaning the API runs them for you, and you have no browser to operate.

The browser use tool (`browser_toolset_20260801`) requires your application to run a browser and execute every call. Choose it when the task means acting on webpages, or when the pages build their content with JavaScript.